A real-estate listing writer has an internal dashboard with a tile labeled "Claude spend today". The tile stays blank all day, and yesterday's figure sometimes grows after it first appears.

Both symptoms follow from how the legacy Usage and Cost API for Claude Console organizations handles time buckets, the fixed intervals that data is aggregated into. The API returns a bucket only after it ends, so results omit the current UTC minute, hour, or day, depending on the bucket width. Cost data from `/v1/organizations/cost_report` is daily. Each UTC day appears only once it is over, and the most recent day can still be incomplete.

The developer should relabel the tile to show the last finished UTC day and mark it as provisional. For same-day activity, the usage endpoint `/v1/organizations/usage_report/messages` offers token counts in finished `1h` or `1m` buckets.